Needing to talk again after an earlier call, text or chat is no reason to hold back, since repeat contact is acceptable at crisis helplines such as the ones Claude points people to. How often is fine can depend on the service, because certain helplines set guidelines on frequency. The way to find out is to raise the question with the person who answers.